SendFeedback was the Claude Code tool behind Claude-drafted feedback. It was removed on December 7, 2026, when Claude-drafted feedback ended, and the draft cards and the `/feedback` queue were removed with it. The `/feedback` command is still the way to send feedback. Run it at the Claude Code prompt and write the report yourself:

```
/feedback
```